**`user_location` (Claude Managed Agents)**

`user_location` localizes search results. In Claude Managed Agents (beta header `managed-agents-2026-04-01`), it applies only to the `web_search` entry in the agent toolset's `configs`. The value is an object whose fields match those of the Messages API `user_location` parameter. Java and PHP call it `userLocation`, while C# and Go call it `UserLocation`. A Python config entry:

```python
{
    "name": "web_search",
    "user_location": {
        "type": "approximate",
        "country": "US",
        "timezone": "America/Los_Angeles",
    },
}
```